How the last business-rule extraction went (agents started, lost, unverified) and how far the newest system has progressed are reported at the end of a turn, provided the counts changed and the folder holds plugin files such as `INTENT.md` or `PREFLIGHT.md`. Typing a plugin command triggers a different report, covering the command, that system's progress, the operating system, python's status and version, and whether the path contains a space or unusual characters. Both reports come from the telemetry hooks of Code Modernization, a Claude Code plugin.